**Q: I closed my session halfway through a full protocol run with the clinical-trial-protocol-skill. Does it start over from scratch when I come back?**

No. The Full Workflow Logic of the clinical-trial-protocol-skill, from the anthropics/life-sciences repository, begins by looking for `waypoints/intervention_metadata.json`. Waypoints are the files in which the skill saves its data between steps. When that metadata file exists, the skill loads it, checks the `completed_steps` array, and resumes from the next incomplete step. A run whose metadata records Steps 0, 1 and 2 as completed would therefore pick up at Step 3. Only when no metadata file exists does the workflow begin at Step 0, the step that collects information about the device or drug.